Bringing the SDK namespace into a C++ file can be done in two ways with the Zoom Video SDK for Windows. One is the statement `using namespace ZOOM_VIDEO_SDK_NAMESPACE;`, which ends in a semicolon. The other, which the partner-built Zoom plugin's Windows API reference writes on its own line with no semicolon, is the macro `USING_ZOOM_VIDEO_SDK_NAMESPACE`.

```cpp
#include "zoom_video_sdk_api.h"

USING_ZOOM_VIDEO_SDK_NAMESPACE
```